**Prefilling a Claude Code sidebar conversation from a key binding**

A key press can open a new Claude conversation in the VS Code sidebar with a prompt already filled in, if you run Claude Code v2.1.330 or newer. Bind the key to `claude-vscode.sidebar.open` and supply the text as an argument:

```json
"args": { "prompt": "Review this file" }
```

The extension's named command for the sidebar is **Open in Side Bar**. It comes with no listed shortcut, and neither do the commands for a separate window (**Open in New Window**) and for terminal mode (**Open in Terminal**).